**The `role` field of a failed storage check**

`role` gives the kind of access held by an account that Anthropic uses to reach your Cloud Storage bucket, when a failed check is about such an account. Its values are `ingest`, `maintenance`, `media_erasure`, `read` and `verify`, and Anthropic may add more. On any other check it is `null`. The field belongs to each `failed_checks` entry in the Claude API's beta Get Google-Managed Project Data Controls response for Claude on Google Cloud's Agent Platform.